**Session requeue after a runner dies**

Requeueing is what the server does when a runner in a Claude Code self-hosted environment (public beta, Team and Enterprise plans) dies in the middle of a session: another runner in the environment picks the session up. Runners are the processes that run cloud sessions inside your network. The new runner works out the checkout path from its own `--base-dir` and `--capacity`. If either value differs from the first runner's, the session resumes in a different working directory. Absolute paths that the agent recorded earlier in edits, tool calls or its own notes then refer to a location that no longer exists.